Personal touches seemed harmless when a photo-printing shop built its support bot in Python:

```python
system = f"Customer {user_id}\n{POLICIES}"
if holiday_rush: system += RUSH_NOTES
if wholesale: system += BULK_NOTES
```

Now the long policy text is almost never reused from one customer to the next. Claude prompt caching works by matching the prompt's prefix exactly, and this code splits it in two ways. The f-string with a user ID (a session ID does the same) gives each customer a private prefix with no cross-user sharing. The conditional sections make every flag combination a distinct prefix, so two flags allow four variants.

The repair keeps the system prompt frozen and delivers the varying details after the last `cache_control` breakpoint, for example as text in a user message:

```python
system = [{"type": "text", "text": POLICIES,
           "cache_control": {"type": "ephemeral"}}]
```